**Saving output files from a Managed Agents session**

Keeping an agent's output requires downloading it before the Claude Managed Agents session is deleted, since files produced by the session are permanently removed with it. Timing matters in this beta feature. A script that downloads the moment the status turns `idle` can miss a file written at the end of the final turn, which may need a few more seconds to show up. The way to catch this is to confirm the expected files in the session's file list before downloading and deleting.